Numbering each page of results while printing message batches calls for explicit control over paging. The Anthropic Go SDK offers it: one call returns one page of a Claude API list as a standard response object whose `Data` field holds the items. The program asks for the next page with `.GetNextPage()`, stops when the page is `nil`, and then checks the error. The first page comes from a `.List()` method.

```go
page, err := client.Messages.Batches.List(context.TODO(), anthropic.MessageBatchListParams{
	Limit: anthropic.Int(20),
})
n := 1
for page != nil {
	for _, batch := range page.Data {
		fmt.Println(n, batch.ID)
	}
	n++
	page, err = page.GetNextPage()
}
if err != nil {
	panic(err.Error())
}
```